**`ListenerResult` (Claude Agent SDK email agent demo, proposed update)**

`ListenerResult` is the TypeScript type for a listener's result in the Claude Agent SDK email agent demo. As given in the undated UI state proposal, it requires a boolean `executed` and a string `reason`, and allows an optional `actions` array of strings. The proposal adds an optional `components` array of `ComponentInstance` objects. Since `ActionResult` gains the same field, both listeners and actions could return component instances.

```typescript
interface ListenerResult {
  executed: boolean;
  reason: string;
  actions?: string[];
  components?: ComponentInstance[]; // NEW
}
```